The organizer of a weekend coding club is putting together a list of tools for members who want to learn while using an AI assistant. Before adding a plugin that asks users to write parts of the code themselves, he wants some sign of how many people have tried it. The claude.com marketplace listing for Learning Output Style, the Claude Code plugin that requests code contributions at decision points, gives a number: it showed 42,241 installs. The figure appeared in the listing's Installs field, next to a "View source" link for the plugin's source. In his notes for the club, he can record that the Learning Output Style listing showed 42,241 installs, describing it as the count displayed on the marketplace page.